# A debugging conversation about oversized cache writes on the Claude API

**Dev:** My agent loop uses prompt caching, but `cache_creation_input_tokens`, the tokens written to cache, is close to the full conversation size on every request. I'm about to add payload logging and diff the requests.

**Lead:** Hold off a moment. That symptom has two families of cause. Either something rewrites the prefix upstream of your breakpoint, or the write happens for a reason that neither a diff nor cache diagnostics can locate. Eliminate the second family first. You can do that from the model and the turn shape.

**Dev:** What does the model have to do with it?

**Lead:** If thinking is enabled and the model is one that strips thinking blocks from prior turns, the invalidation occurs on the server. Your logged payloads will not reveal it, and cache diagnostics, the opt-in server-side comparison some platforms offer, will not localize it.

**Dev:** Thinking is off here. And the turn shape?

**Lead:** Count the positions a single turn appends. Above 20, the previous cache entry is pushed out of the 20-block lookback window. Every request then rewrites the whole conversation, with byte-identical payloads, so both tools come back empty.

**Dev:** One turn fires thirty tool calls in parallel. Is that it?

**Lead:** Not by itself. A parallel tool-call run collapses to one position: consecutive `tool_use` blocks count once, and so do consecutive `tool_result` blocks.

**Dev:** Counted that way, my turns add about five positions.

**Lead:** Then both invisible causes are ruled out, and an upstream rewrite of the prefix is what remains. Now the diff is worth running.